Lena runs a newsroom's internal tooling. Her research agent should keep its toolset, but she doesn't want it running shell commands or editing files, whatever the baseline for the other tools says.

Her agent is an `anthropic_beta_bedrock_agent`, the Anthropic Terraform provider's resource (public beta) for a Managed Agents agent on Amazon Bedrock. Under `tools.agent_toolset_20260401.configs`, the list of per-tool overrides, the `bash`, `edit` and `glob` blocks each have an optional Boolean named `enabled`. It sets whether that tool is enabled and available to Claude. The value overrides the setting in `default_config`, the default configuration applied to all tools in the set, so Lena can switch off two tools without touching the baseline:

```terraform
tools = [{
  agent_toolset_20260401 = {
    configs = [
      { bash = { enabled = false } },
      { edit = { enabled = false } },
    ]
  }
}]
```